The custodian, source 3 in the `/pre-meeting` skill of Anthropic's Claude for Financial Advisors plugin (Schwab is the one named), gets special handling when it isn't connected. Claude leaves it unnamed in the line it sends before pulling data, in any list of what it searched, and in the prep document. It does come up when the advisor asks what Claude would need from them: Claude then lists the custodian among the optional sources, along with what it adds.